The archive operation in Claude Managed Agents applies to agents and environments as well as to sessions, and it is irreversible for all three. For an agent or an environment it has a further effect: once the resource is archived, no new session can reference it. Before archiving either one, confirm that nothing still needs to start sessions with it, because the step cannot be taken back afterwards.